To create, inspect, change or remove a phone site in Zoom Phone, a developer has five operations, as inventoried in `skills/rest-api/references/phone.md` of the partner-built Zoom plugin (GitHub repository anthropics/knowledge-work-plugins). Listing sites is `GET /phone/sites`, operation ID `listPhoneSites`, and creating one is `POST /phone/sites`, operation ID `createPhoneSite`. Work on an existing site goes through `/phone/sites/{siteId}`: `GET` returns its details (`getASite`), `PATCH` updates those details (`updateSiteDetails`), and `DELETE` deletes the site (`deletePhoneSite`).